**What does the k12-lesson-plan-creation skill do to stop number lines from losing their end labels when printed?**

Its Design canvas guide, `claude-artifact.md`, tells Claude that a number line or other drawing must keep its end labels and marks inside its own box with room to spare. The stated reason is that whatever touches the edge is cut off. Anthropic's guide has two related rules for these pages, which a teacher exports as a PDF to print. Cut-outs are drawn at true size, and nothing goes on a page if it only works on a screen.